# Comparison: the two mode types for Claude Code managed settings

An organization's Claude Code managed settings have a mode, and the beta Claude API defines two similarly named types for it. One represents the mode, and the other, whose name ends in `Param`, is the parameter type for the mode. Each is a choice between two alternatives, one with "Organization" in its name and one with "RBACGroups". RBAC stands for role-based access control.

| | Mode type | Parameter type |
|---|---|---|
| Name | `BetaClaudeCodeManagedSettingsMode` | `BetaClaudeCodeManagedSettingsModeParam` |
| Organization alternative | `BetaClaudeCodeManagedSettingsOrganizationMode` | `BetaClaudeCodeManagedSettingsOrganizationModeParam` |
| RBAC Groups alternative | `BetaClaudeCodeManagedSettingsRBACGroupsMode` | `BetaClaudeCodeManagedSettingsRBACGroupsModeParam` |

Every name in the right column is the name in the left column with `Param` added at the end.

Both alternatives of the parameter type are objects, and a `type` field tells them apart. For `BetaClaudeCodeManagedSettingsOrganizationModeParam` the value is `"organization"`:

```json
{ "type": "organization" }
```

For `BetaClaudeCodeManagedSettingsRBACGroupsModeParam` the value is `"rbac_groups"`, in lowercase with an underscore:

```json
{ "type": "rbac_groups" }
```

Changing the mode is the job of the Update Claude Code Managed Settings Configuration endpoint, found in the beta organization section of the API at `POST /v1/organizations/claude_code/managed_settings/configuration`. That endpoint handles more than the mode. It can alter the RBAC Group order instead, or alter the mode and the order together, and it does so in one atomic write.